The `seo-audit` skill in the Marketing plugin of Anthropic's anthropics/knowledge-work-plugins repository declares its name and expected arguments in its frontmatter, the metadata block at the top of the skill file:

```yaml
name: seo-audit
argument-hint: "<url or topic> [audit type]"
```

Running `/seo-audit` triggers it. So does asking for an SEO (search engine optimization) audit, keyword research, content gap analysis, a technical SEO check or a competitor SEO comparison.